**Which errors should I handle when revoking a Claude API key?**

I'm adding error handling to an internal tool that revokes keys. Does this call have any failure codes of its own, or just the usual HTTP ones?

**Answer:** Plan for both kinds. The Claude API's Revoke API Key endpoint, `POST /v1/organizations/api_keys/{api_key_id}/revoke`, has two specific error codes:

- `api_key_requester_unconfirmed` (HTTP status 403)
- `sandbox_egress_restricted` (HTTP status 403)

Because the two share status 403, the HTTP status alone won't tell them apart; read `error.details.error_code` in the response body to see which one you got. Like any Claude API method, the endpoint can also return the general HTTP errors. Among those, a 5xx needs special handling: the API key might still work, so your tool should send the revoke request again.